**Release status and access for memory on my own infrastructure**

*My lead asked for a one-paragraph summary: what API is this under, how mature is it, what do we need to switch it on? "This" being memory stores for agents whose sandboxes we host.*

Memory stores in self-hosted sandboxes are part of the Managed Agents API on the Claude API. They are in beta, and that status holds on every model, including `claude-opus-5-6`, `claude-sonnet-5-6` and `claude-haiku-5-5`. Requests need this beta header:

```
managed-agents-2026-04-01
```

Beta headers give access to experimental features before they become part of the standard API. On your side, the worker that mounts the stores must be `ant` CLI 1.33.0 or later, or `EnvironmentWorker` from the Python, TypeScript or Go SDK.